**Timeline: what is decided when, from saving a coordinator to running it (Claude Managed Agents, beta, Python SDK)**

A multiagent setup has a coordinator agent and a roster, the list of agents it can delegate to. The steps below follow a support-content team that uses `multiagent_20261001`, a type that Amazon Bedrock does not accept.

**1. The workers are stored.** A fact checker and an editor are created as ordinary agents with no `multiagent` field of their own.

**2. The coordinator is saved.** `agents.create()` or `agents.update()` receives the roster:

```python
multiagent={
    "type": "multiagent_20261001",
    "subagents": {
        "type": "enabled",
        "predefined_agents": [
            {"type": "agent", "id": fact_checker.id},
            {"type": "agent", "id": editor.id, "version": 4},
            {"type": "self"},
        ],
    },
}
```

The fact checker's entry has no `version`, so it is pinned to the version that is latest at this moment. The editor is pinned to version 4. A bare ID string would instead reference the agent's latest version.

Depth is checked here as well. Had the editor carried `multiagent` itself, in the `multiagent_20261001` or the `coordinator` form, the call would fail with a validation error. Delegation goes one level deep, and the platform rejects a deeper hierarchy instead of flattening it.

**3. The session is created.** `client.beta.sessions.create(agent=coordinator.id, environment_id=env.id, ...)` names the coordinator alone, since the roster is resolved from the coordinator's config. Dynamic workflows, runs for work with many pieces, were not disabled in step 2, so this call should also carry a `budget`.

Overrides enter at this step. If the session uses `agent_with_overrides`, the coordinator and every `self` copy it spawns take the overrides, while the fact checker and the editor keep their as-created configuration.